`user_profile_id` has a different spelling across the Anthropic SDKs: `.userProfileId()` in Java, `userProfileID` in PHP, `UserProfileID` in C# and Go, and `--user-profile-id` in the `ant` CLI. In each case, setting it to an end customer's `uprof_` user profile ID makes the SDK or CLI add the `anthropic-user-profile-id` header to the Claude API request. The Python form is shown here, with `profile_id` holding the stored ID.

```python
client = anthropic.Anthropic()

message = client.messages.create(
    model="claude-opus-5-6",
    max_tokens=1024,
    messages=[{"role": "user", "content": "Hello, Claude"}],
    user_profile_id=profile_id,
)
```